**When Space Grotesk keeps turning up**

Banning the most familiar typefaces does not guarantee variety, because a model can swap them for another habitual choice. Anthropic's sample design prompt anticipates this and tells Claude:

```text
You
still tend to converge on common choices (Space Grotesk, for example) across
generations. Avoid this: it is critical that you think outside the box!
```

The same text rules out Inter, Roboto, Arial and system fonts as overused, and requests typefaces that are beautiful, unique and interesting. It belongs to the `<frontend_aesthetics>` system prompt snippet, offered for frontend work with models like Claude Opus 4.5 and Claude Opus 4.6.